**Repeating a service account removal**

Removing the same service account from the same workspace twice has the same effect as removing it once, because this removal in the Claude API is idempotent. The property applies to the following request, which takes an OAuth access token scoped to `org:admin` rather than an Admin API key:

```
DELETE /v1/organizations/workspaces/{workspace_id}/service_accounts/{service_account_id}
```

That request is the Delete Service Account Workspace Member endpoint.